**Q: Most of our repos are on GitHub, but a few live on a different git host. Are those off limits in a Claude Code self-hosted environment?**

They can work, depending on how the session starts. Sessions in a Claude Code self-hosted environment check out repositories from GitHub or GitHub Enterprise Server. Sessions started from the terminal with an `--environment` dispatch can also use another git host, subject to the requirements for starting a session that way. GitHub Enterprise Server has its own network requirements.

The runner, the program inside your network that executes the session, clones the repository with credentials you configure. Self-hosted environments are in public beta for Team and Enterprise organizations and are off by default.